A `workspace_rate_limit` entry, returned by the Claude Rate Limits API workspace endpoint, has the fields `workspace_id`, `rate_limit_id`, `type`, `group`, `models` and `limits`. In the documented examples, `rate_limit_id` equals the `id` of the organization entry for the same group, and `group.id` is identical in both. This example is shortened to one limiter.

```json
{
  "workspace_id": "wrkspc_01JwQvzr7rXLA5AGx3HKfFUJ",
  "rate_limit_id": "rlt_01NwFawrTvAijwqn8AjKVBPS",
  "type": "workspace_rate_limit",
  "group": {
    "type": "model_group",
    "id": "rlg_01Hq7YkP3mZ9dTwRx4cVbN2s",
    "display_name": "Claude Opus 5.5"
  },
  "models": ["claude-opus-5-5", "claude-opus-5-6"],
  "limits": [
    { "type": "requests_per_minute", "value": 1000, "org_limit": 4000, "source": { "type": "workspace" } }
  ]
}
```